The `tunnel` chart for a Claude Enterprise MCP tunnel should be rendered and reviewed before it is installed. Run this from the directory that holds `values.yaml`, with the chart version and digest that you verified:

```bash
helm template mcp-tunnel \
  oci://us-docker.pkg.dev/anthropic-public-registry/charts/tunnel:<chart-version>@<chart-digest> \
  -n mcp-tunnel \
  -f values.yaml > rendered.yaml
```

Then open `rendered.yaml` and compare the digest on each `image` with the digests that you verified. One case differs: if you built an image on top of a verified one for a forward proxy, it shows your own digest.